A language school bought a conversation-practice app from a freelance developer, along with a database of students' saved chats with Claude Fable 5.2. The school plans to resume those chats using its own, unrelated account.

The transfer loses something. Saved Claude Fable 5.2 responses can include `thinking` blocks, which hold the model's reasoning, and the API drops Claude Fable 5.2 thinking blocks that another account produced. Chats created through the freelancer's account and replayed through the school's would continue without those blocks.

To keep them, each stored conversation has to be replayed through the account that produced it, or through an account linked to that one. A practical step is to record the originating account next to every saved chat and route the replay accordingly. Claude Mythos 5.2 thinking blocks follow the same rule.